An engineer at a home insurer has an agent that checks three facts about a claim, one after another, before it rules on the claim. Adjusters wait through every step. She wants evidence before restructuring anything.

Parallel subagents on the Claude Messages API fit this job. A subagent is a separate request with its own `messages` array. In the Claude Cookbook's latency optimization demo, published November 2, 2026, Opus 5.5 first answered three claim-record questions in turn in its own conversation and then decided, with a median total of 9.5 seconds. Handing the same lookups to three Haiku 5.5 subagents running side by side, with Opus 5.5 deciding from their answers, took 5.7 seconds, ×0.60 as long. Every request ran at low effort, and both setups got all five decisions right. Latency changes with service conditions, so her own numbers may differ.